A business owner who receives an unusually short outreach draft from Claude may find a note with it explaining why. The sample wording says there is "No specific trigger on this one," which makes the message "a straight cold intro." It adds that the draft was kept shorter on purpose, because "there's nothing to reference and pretending otherwise is worse." Such a note is meant for drafts without a hook, where no signal, connection or specific fact exists. The wording appears in the Slop Test, a reference file of the outreach-composer skill in Anthropic's Small Business plugin.